At a bakery chain, a manager opened `menu.json`, liked the prices, and twenty minutes later approved the agent's command `cp menu.json live/`. The menu boards then showed different prices.

This can happen in a Claude Managed Agents session with async tools, where the agent keeps working while a call waits for a decision. The `user.tool_confirmation` that you send covers the call's input, here the command text. It doesn't cover the files, the shell's working directory or the shell's variables, and other calls can change those during the wait.

Two related assumptions also fail. The agent can reach the same goal another way before you answer, so a pending approval doesn't mean that the menu is untouched. Order isn't held either: a call that you allow can start while an earlier call still waits.